A grid of per-category charts can end up with unused cells, more categories than colors, or just one category. Unused cells are removed from view with `set_visible(False)`. Indexing the six-color palette with a modulo makes colors repeat once they run out. A single category is handled by `[axes]`, while more than one calls for `axes.flatten()`. A `fig.suptitle` at `y=1.02` labels the whole figure. These steps belong to the small-multiples pattern in the data-visualization skill of Anthropic's Data Analyst plugin.

```python
PALETTE_CATEGORICAL = ['#4C72B0', '#DD8452', '#55A868', '#C44E52', '#8172B3', '#937860']

axes = axes.flatten() if n_cats > 1 else [axes]

# color for panel i
PALETTE_CATEGORICAL[i % len(PALETTE_CATEGORICAL)]

# Hide empty subplots
for j in range(i+1, len(axes)):
    axes[j].set_visible(False)

fig.suptitle('Trends by Category', fontsize=14, fontweight='bold', y=1.02)
```